**I found a sample eval runner written for the first-party Anthropic API. Our Claude app runs on Vertex AI. Can I keep the sample's client setup?**

No, change it to match your app. Claude is reachable through the first-party Anthropic API, Claude Platform on AWS, Amazon Bedrock, Vertex AI and Foundry, and an eval runner has to use the client class and model-ID format of the provider that the app under test uses. For you, that means the Vertex AI client class and Vertex AI's model-ID format.

The rule covers all the runner's code, including judge calls, where a model is called to grade outputs. Check the app's entry point to confirm the provider, then update every call in the sample.